Families want a social worker's full attention and fewer delays, so they are often very open to AI help with paperwork. Agency leaders want to reduce burnout and retain skilled staff, so adoption happens quickly. Both observations come from Felicia Curcuru in Anthropic's customer case study, where supervisors also called AI-assisted reports "consistently more thorough and accurate" than what they typically see. Curcuru is the CEO of Binti, the child welfare technology company whose Claude-powered tools these remarks concern.